**We compact on a timer, every few minutes, regardless of what the agent is doing. Anything wrong with that for Claude Sonnet 5.5?**

A timer can fire in the middle of a tool round, and compaction must never happen there. A tool round is open whenever an assistant turn contains a `tool_use` that hasn't yet received its `tool_result`. On Claude Sonnet 5.5, and the other Claude API models with preserved thinking (where replayed `thinking` blocks are checked against the conversation that produced them), that pending assistant turn goes back with its thinking intact.

Add a guard to the timer: if any `tool_use` is still waiting, defer the compaction until its `tool_result` is in and the round is complete.